# Figure catalogue for the Clinical Trial Forecast finalization prompt

The `sim_finalize.md` prompt in Anthropic's Clinical Trial Forecast skill (repository `anthropics/life-sciences`) specifies eight figures that Claude draws from an accepted Monte Carlo simulation of a trial. PTS stands for the simulated probability of success. All eight are 150 dpi PNG files made with matplotlib and stored in `figures/`, each with a takeaway title, units on its axes and a one-sentence caption in `figures/captions.json` as {filename: caption}. Earlier figures stay if they remain correct.

- **`effect_waterfall.png`** traces the effect chain from phase 2 onward and opens the report.
- **`anchor_convergence.png`** draws the independent routes to the true effect, such as phase-2 translation, class/reference-class readthrough or a mechanism-based construction, as horizontal point-and-interval bars. The simulation's median is marked and the convergence corridor is shaded. With only one construction, a single axis shows the phase 2 point estimate, the shrunk estimate, the attenuated true-effect distribution and the design assumption instead.
- **`pos_sensitivity_curve.png`** plots the conditional probability of success against the true effect on the primary endpoint.
- **`winners_curse.png`** lays the observed effect conditional on success over the true-effect distribution of all iterations and annotates the gap between their medians. The prompt defines the winner's-curse gap as observed-conditional-on-success minus the true median.
- **`tornado.png`** gives PTS at each key parameter's 10th and 90th percentile, sorted by swing.
- **`pts_vs_n.png`** sets PTS against a sample-size multiplier.
- **`endpoint_binding.png`** shows each endpoint's success probability and its probability of being the binding constraint.
- **`epistemic_decomposition.png`** is a heatmap of PTS by quintile of the true effect × quintile of the control rate, which separates a "weak drug" from an "unlucky trial".